**Q: I'm new to this. I captured video and audio from a meeting with the Zoom Meeting SDK for Windows, and now I have a .yuv file and a .pcm file. Why do I have to type so many options just to play them?**

Those files have no headers. Nothing inside a raw YUV video file or raw PCM audio file describes its format, so you must state the format explicitly when you play the file with ffplay or convert it with ffmpeg. The zoom-meeting-sdk-windows skill, part of the partner-built Zoom plugin in anthropics/knowledge-work-plugins, makes this point before giving its commands. Video needs the frame size and pixel format, and audio needs the sample format, sample rate and channel count:

```cmd
ffplay -video_size 1280x720 -pixel_format yuv420p -f rawvideo output.yuv
ffplay -f s16le -ar 32000 -ac 1 audio.pcm
```